Developers who want an AI partner working beside them as they code are the audience for Cascade, the coding agent that Windsurf offers together with its AI-native Integrated Development Environment, or IDE. Both the agent and the IDE are powered by Claude, according to a customer case study from Anthropic. That study refers to the company behind them, Windsurf, as a leading AI coding platform.